Kenji, an engineering manager, watched a colleague give Claude Code a finish line in the terminal and then leave it working turn after turn until the tests passed. His team doesn't all work that way. One person prefers the desktop app, another connects through Remote Control, and a third runs Claude Code from shell scripts. He wonders whether they can use the same trick.

They can. The feature is the `/goal` command, which sets a completion condition that a model checks after each turn. Besides an interactive terminal session, `/goal` works in non-interactive mode, in the desktop app, and through Remote Control. A condition looks like this:

```text
/goal all tests in test/auth pass and the lint step is clean
```

The script user reaches non-interactive mode by starting Claude Code with the `-p` flag.